**Reading an environment `config` line by line**

*Inherited some Python that creates a Claude Managed Agents environment. Can someone walk me through the nested dict?*

An environment defines the sandbox where the agent runs. Here is the typical starter call in the beta Python SDK:

```python
environment = client.beta.environments.create(
    name="quickstart-env",
    config={
        "type": "cloud",
        "networking": {"type": "limited", "allow_package_managers": True},
    },
)

print(f"Environment ID: {environment.id}")
```

The outer `"type": "cloud"` selects an Anthropic-managed cloud sandbox. The inner `"type": "limited"` sets limited networking, and `allow_package_managers` set to `True` lets code in the sandbox reach public package registries and code hosts. `environment.id` is the new environment's ID.

Notice what's absent as well. This config lists no `allowed_hosts`, and under `limited` networking that list also governs web search and web fetch, so both return no results until you add hosts.